**Reloading the environment only when particular files change**

Reloading variables on every directory change can be broader than needed when only `.envrc` or `.env` matters. Claude Code can watch named files instead. The names are joined with `|`, as in `".envrc|.env"`, and for the watch list each piece is treated as a literal filename, not as part of a regex. A fitting command refreshes `CLAUDE_ENV_FILE`, which Claude Code runs ahead of each Bash command:

```bash
direnv export bash > "$CLAUDE_ENV_FILE"
```

The list of filenames is the `matcher` of a hook registered under the `FileChanged` event.